**LOINC vital-sign codes in the fhir-developer skill**

The fhir-developer skill in Anthropic's Claude for Healthcare plugin gives a short table of common LOINC codes for vital signs. LOINC is one of the coding systems the skill covers, identified in FHIR by the URL `http://loinc.org`. The table has five entries, covering heart rate, both blood pressure readings, temperature and oxygen saturation:

| Code | Description |
|---|---|
| `8867-4` | Heart rate |
| `8480-6` | Systolic blood pressure |
| `8462-4` | Diastolic blood pressure |
| `8310-5` | Body temperature |
| `2708-6` | Oxygen saturation (SpO2) |